Command channel messages in the Zoom Video SDK are not persisted. The command channel carries custom data between participants in a session, and the Web example in the Zoom plugin of Anthropic's knowledge-work-plugins repository spells out the consequence: "late joiners won't receive previous commands." A command sent before someone joins the session is therefore never delivered to that person.